A startup's technical founder has a long to-do list and must decide which items to hand to an AI tool and which to do herself. Anthropic's 2026 Agentic Coding Trends Report records how engineers describe drawing this line. They use AI for tasks that are easily verifiable, well-defined or repetitive. They keep for themselves high-level design decisions and anything requiring organizational context or "taste."

To borrow that pattern, the founder can ask of each item whether its result is easy to check, whether it is clearly specified, or whether it repeats; such items match what engineers say they give to AI. An item that sets the overall design, depends on knowing the organization, or calls for taste matches what they retain. The report presents this as engineers' description of their own practice.